**Context editing is on, and now the app wants a summary**

An agent relies on context editing for its regular turns, and its developer adds a step that asks Claude to summarize the conversation at a moment the code chooses. The two settings can't travel together in a single Messages API request. Context editing, like threshold compaction, is configured through `context_management`, while the application-triggered summary is on-demand compaction, a beta feature requested with the `compaction` parameter. A request may carry one of these fields but not both.